The `vault_ids` field in the Field monitor deployment file for Claude Managed Agents ships as an empty list. Meanwhile the agent that the deployment references, defined in `agent.md`, declares the Notion MCP server under `mcp_servers` with the URL `https://mcp.notion.com/mcp`.

```yaml
name: Weekly field digest
agent: "./agent.md"
environment_id: "./environment.yaml"
vault_ids: []
```